Text to SQL with Claude, meaning the conversion of natural language questions into SQL queries, offers accessibility and efficiency among its benefits. Accessibility means that non-technical users can query a database without knowing SQL syntax, which makes data easier to reach within an organization. Efficiency refers to data analysts and data scientists, who can prototype queries quickly by describing them in natural language. Both benefits appear in the Claude Cookbook guide of September 23, 2024, which uses `claude-sonnet-5-5`.